Ruth, who works on search for a library's MCP server, has a list of queries that readers typically type. She would like a load test to replay those queries in place of one fixed word.

The MCP Inspector's `--load-args-file <file>` fits. It reads NDJSON, one JSON object per line:

```json
{"query": "gardening"}
{"query": "atlas {{seq}}"}
```

```bash
mcp-inspector --cli <server> --method tools/call --tool-name search \
  --load --load-args-file args.ndjson --load-duration 30
```

Each call takes the next row in turn and the file cycles; `--load-args-random` picks a random row instead. The row is merged over any `--tool-arg` and `--tool-args-json` arguments, and the row wins on a shared key, so Ruth can keep common settings on the command line. Placeholders inside a row, like `{{seq}}` (the call's number), are substituted too. The flag can't be combined with `--load-scenario`.